**Q: Which exporter prints Anthropic Go SDK spans to the console in readable form, and what's the import path?**

Use OpenTelemetry's `stdouttrace` exporter, imported from `go.opentelemetry.io/otel/exporters/stdout/stdouttrace`, with its pretty-print option. An exporter is the piece that outputs finished spans, and this one writes each span to the console. The constructor returns two values, the exporter and an error, so check the error before going on:

```go
exporter, err := stdouttrace.New(stdouttrace.WithPrettyPrint())
if err != nil {
    panic(err)
}
```

Creating the exporter is only the first step. Build a tracer provider from it with `sdktrace.NewTracerProvider(sdktrace.WithSyncer(exporter))`, then register that provider with `otel.SetTracerProvider(provider)` before the first Claude call you want traced.